To keep two Claude Code sessions out of each other's way, a game developer has been duplicating his project folder by hand, naming the copies "project-2" and "project-3", and pasting changed files back at the end of the day. He regularly loses track of which copy holds what.

Git worktrees do this job properly. A worktree is like an extension of Git's branching functionality: it creates a complete copy of the project in a separate directory on the machine. The condition is that the project is managed by Git. His is, so he can use worktrees immediately.

They suit parallel Claude Code work because each instance gets an isolated directory on its own branch. Finished work returns to the main branch through a commit and an ordinary Git merge, with no manual file pasting.